Managed Agents on Claude Platform always runs with thinking on, meaning that Claude can reason through a problem before answering. Managed Agents chooses the thinking configuration itself, and an agent definition contains no `thinking` field. To tune the reasoning, a developer sets effort on the agent's model, which changes how readily and how deeply Claude thinks. A session signals thinking with an `agent.thinking` event, which carries no text.